`targets.retrieve(target_id, *, bundle_id)` and `targets.delete(target_id, *, bundle_id)` are the two beta methods in the Anthropic Python SDK that address one target of a Claude Tag bundle. Both use the path /v1/organizations/claude_tag/bundles/{bundle_id}/targets/{target_id}. `retrieve` sends GET and returns a `BetaClaudeTagBundleTarget`. `delete` sends DELETE and returns a `BetaClaudeTagDeletedBundleTarget`. They live under `client.beta.organization.claude_tag.bundles`, where `client` is an SDK client.

```python
targets = client.beta.organization.claude_tag.bundles.targets

target = targets.retrieve(target_id, bundle_id=bundle_id)
removed = targets.delete(target_id, bundle_id=bundle_id)
```